**How risk detection being off can affect a paused agent's page**

Risk detection can be off on a self-hosted Claude Managed Agents server for several reasons, such as `risk_detection.serve` being `false`. The startup log helps to find the cause, with lines like `risk_detection.serve stays off`, `the database has not applied`, `lacks privileges`, or `could not be checked`. One possible symptom in the console is an agent's page that lacks **Resume**. Treat that missing control as a prompt to run the same checks as for risk detection not showing in the console.